Some Claude Code plugins are installed by a command that their marketplace entry runs, which is called a `command` source. If that command times out, gets killed by a signal, or exits with an error, the JSON result of `claude plugin install --json` records it as `commandFailed: true`. In a different case, where the install goes through and the command wrote something to stderr, the result records `commandPrinted: true`. Scripts that rely on either field need Claude Code v2.1.330 or later.